An antiques marketplace gets two kinds of web-research requests: everyday maker lookups that its agent nearly always answers, and hard provenance puzzles. The developer wants a single architecture for both and wonders whether splitting work between models will cut spend.

Delegation on Claude Platform means an orchestrator model passing work to a worker model, and Anthropic's BrowseComp results show the payoff depending on the problems. On 10 selected problems that the model reliably solved, a Claude Fable 5 orchestrator with one Claude Sonnet 5 worker averaged $6.45 USD per run against $11.99 USD for Claude Fable 5 alone, roughly half. Delegated figures carry a measurement band of about 20%. On the full, harder BrowseComp set, Claude Fable 5 alone reached the accuracy of the orchestrator configuration measured there for 22% to 30% less.

That suggests testing delegation on the everyday lookups and Claude Fable 5 alone on the puzzles.